**Community answer: "My reopened chats fail on Claude Opus 5.6, but new chats work"**

> Users of my journaling app can reopen old threads. I load rows from my database, reconstruct `messages`, and call `claude-opus-5-6` on the Claude API. New threads are fine, but reopened ones get a 400 error. My loader ignores thinking blocks that have no text. Any ideas?

You are probably failing the prefix check. Claude Opus 5.6 is a model with preserved thinking, so every request that returns thinking blocks to it is tested. For each block, the API looks at the block's *prefix*: the `system` prompt, the `tools`, and all the messages ahead of it. Claude's reasoning in that block concerns precisely that content, so the content has to match.

A request fails when `system`, `tools`, or an earlier message was edited after Claude wrote the block. It fails too when a thinking block that sat between other thinking blocks has been dropped or relocated.

Your description includes two known causes:

1. **Rebuilding a saved conversation.** This is a recognized source of prefix check failures, and it has its own fix, separate from the fixes for changing prompts or tools.
2. **Ignoring empty thinking blocks.** Each assistant turn should go back exactly as the API delivered it, and blocks with empty text are part of that turn.

One warning before you test on another model: a failed check doesn't produce a 400 error everywhere, because the result depends on the model. With `prefix_mismatch_behavior` unset, Claude Opus 5.6 returns the 400 error, except for Message Batches API items, while Claude Sonnet 5.5 may or may not return it. A quiet response doesn't prove that the check passed, so write code for both the error and the case with no error.